A researcher at a policy institute is collecting industry opinions on whether American AI models hold a lead in finding software flaws, and on why the government should be able to use them.

One opinion comes from Brad Medairy, president of national cybersecurity at Booz Allen, quoted in Anthropic's November 30, 2026 announcement of Claude Mythos 5.2 in AWS GovCloud (US). "To ensure U.S. advantage against adversaries, it's critical that the government can use cyber models to proactively harden against rapidly evolving threats," he said. He added: "Our research shows that vulnerability discovery remains a clear U.S. advantage over other global models — an important differentiator to maintain."

She should credit the finding to Booz Allen's research and mention that Booz Allen took part in Anthropic's earlier limited-access program for Claude Mythos models.